"Insert chart" is the toolbar option for charts in Claude Sheets, the beta spreadsheet inside Claude (Pro, Max, Ultra, Team, and Enterprise plans). Select cells with numbers, choose it (or right-click and select "Make chart"), and pick a chart type. You can instead describe the chart and select "Make this chart." "Conditional formatting," in the toolbar or right-click menu, colors selected cells by a rule; typing one like "red if over budget" and selecting "Write rules" has Claude set it up. Work that Claude does counts toward usage limits.